# Worked Example: An Afternoon of Background Work in Claude Code

Dana runs Claude Code 2.1.299 (October 14, 2026) locally, which also includes the changes from 2.1.296 (October 9, 2026).

**Step 1: backgrounding.** Dana presses `←` to move her session to the background and starts a `!` command while the move is under way. The command is stopped. Version 2.1.296 changed this behavior: a turn or `!` command begun during that transition was from then on stopped, where earlier it finished out of sight.

**Step 2: reading notifications.** Three background agents report in. One notification says that its agent is only waiting on its own background work. Another says that her follow-up message arrived too late for the agent's result. The third says that a usage limit stopped the agent. Version 2.1.299 improved background agent notifications to spell out these three cases, so Dana knows that the second result does not reflect her message.

**Step 3: a skipped tool call.** In an auto mode session she sees a dim row labeled "Not run". Auto mode's check had no usable answer, so the call did not execute. Before 2.1.296, the same event appeared as a red error.

**Step 4: watching artifacts.** Her project has 18 published artifacts to follow. The earlier cap of 10 would have left eight unwatched. Version 2.1.299 raised the number that a local session can watch at once to 25, so all 18 fit.